**Q: What do I gain by grouping Anthropic's cost report on "description"? It sounds like free text.**

It yields structured detail. On `/v1/organizations/cost_report` in the legacy Usage and Cost API, `group_by[]=description` returns detailed breakdowns, and the response includes parsed fields such as `model` and `inference_geo` (the data residency dimension). The description field is also where code execution costs appear, grouped under `Code Execution Usage`. That matters because the usage endpoint, `/v1/organizations/usage_report/messages`, does not include code execution.

```bash
curl "https://api.anthropic.com/v1/organizations/cost_report?\
starting_at=2025-01-01T00:00:00Z&\
ending_at=2025-01-31T00:00:00Z&\
group_by[]=description" \
  -H "anthropic-version: 2026-10-21" \
  -H "x-api-key: $ANTHROPIC_ADMIN_KEY"
```

The call needs Admin API credentials, and costs arrive as decimal strings in cents.